**`431` responses are not logged by the Claude apps gateway**

The `431` status is what the Claude apps gateway returns when a request's headers exceed its size limit: 256 KiB, the value of `limits.max_request_header_bytes` if set, or 16 KiB on versions before v2.1.284. For these rejected requests the gateway writes no log line and no audit event. An operator who searches the gateway's log or its audit events for such a failure therefore finds no record of it.